Amara maintains an open-source plugin and is about to commit a new Claude Code slash command. She wants a quick final check of the metadata at the top of the file.

The frontmatter reference in the plugin-dev plugin's command-development skill gives six items to verify before committing a command:

- The YAML syntax is valid, with no errors.
- The description is under 60 characters, the length recommended for clean display in `/help`.
- `allowed-tools` uses the proper format, such as `Bash(git:*)`.
- `model` is a valid value if specified: `sonnet`, `opus` or `haiku`.
- `argument-hint` matches the positional arguments.
- `disable-model-invocation`, which blocks programmatic invocation when true, is used appropriately.

Amara's command passes the argument check because its single hint lines up with `$1`:

```yaml
---
description: Fix issue by number
argument-hint: [issue-number]
---

Fix issue #$1...
```